A mobile app engineer has the CLAUDE.md Management plugin from anthropics/claude-plugins-official. He wonders what he has to say to get his project's context files reviewed, and what Claude may touch while reviewing them.

The description of the plugin's claude-md-improver skill answers the first question. It says to use the skill when a user asks to check, audit, update, improve or fix CLAUDE.md files, the files that give Claude Code its project context. It also applies when the user mentions "CLAUDE.md maintenance" or "project memory optimization". A request such as "check if my CLAUDE.md is up to date", taken from the plugin's README, fits.

The skill's header lists five tools, which answers the second question:

```
tools: Read, Glob, Grep, Bash, Edit
```

Edit is the tool that applies changes, and the skill uses it after the user approves them.